Claude Fable 5.2 and Claude Mythos 5.2 are priced alike in fast mode, the premium option that raises output tokens per second when a request sets `speed: "fast"`. Input costs $16 USD / MTok and output costs $80 USD / MTok on both models, where MTok means one million tokens. There is one platform exception. On Claude Models on Google Cloud (Google managed), Google Cloud sets the fast mode price, so the $16 and $80 figures don't determine what is charged there.